A staffing manager needs assessments for a warehouse supervisor, a junior accountant and a customer support agent, each testing different skills, and she needs them soon. Her worry is that a tool flexible enough for all three will be slow to set up.

Skillfully designed its "Lego LLM" infrastructure for that tension. Lego LLM combines multiple AI models acting in concert to produce one seamless simulated experience, with no additional model training. CEO Brett Waikart explained that employers need something "flexible enough to meet the unique skill requirements of any given role, but also one that's fast and easy to deploy." He added: "With Claude and Lego LLM, we can create just about anything our employers ask for—it's just like building with Legos."